# Design note: reporting artifact creation by RBAC group

**Goal.** A dashboard shows daily artifact activity for each RBAC (role-based access control) group, using the Claude API's beta endpoint `GET /v1/organizations/analytics/artifacts`.

**Data shape.** The endpoint's base result is the organization's full cube of `artifact_type` and `is_shared` combinations. The `group_by[]` parameter splits it further and accepts `product`, `user_id` and `rbac_group_id` in any combination, up to 100 entries. The overview screen sends `group_by[]=rbac_group_id`. Rows arrive in the `data` array as `BetaAnalyticsArtifactActivity` objects, next to a `next_page` value that is a string or null. The example row includes `rbac_group_id` and `rbac_group_name`, along with `artifact_type`, `is_shared`, `product`, `user_id` and the counts `artifacts_created_count`, `published_artifacts_created_count` and `distinct_user_count`.

**Overlap between groups.** Grouping credits a user to every group that the user held at any moment of the requested UTC day. A member who leaves Design for Research at noon is attributed to both. The grouped rows are therefore not an exclusive partition, and adding them up can count the same activity more than once. The dashboard takes organization totals from a separate ungrouped request.

**Single-group view.** The detail screen scopes the cube with `filter[]=rbac_group_id:{id}`. Two forms of identifier work: the tagged id beginning with `rbac_group_`, which responses and the spend-limits API both emit, or a bare group UUID. The dashboard reuses the tagged id from the overview rows.

**Attribution rule.** The filter applies time-of-usage attribution. It matches users who held the group at any point during each covered UTC day, so a past day reflects membership on that day.